The `read:compliance_activities` scope is the permission needed to read the Activity Feed in Anthropic's Compliance API. The Activity Feed is the record of an organization's activities, served at `/v1/compliance/activities`. Two kinds of credential can carry the scope: a Compliance Access Key or an Admin API key. Whichever of the two an integration uses, that key has to hold the scope.